Leila writes an industry newsletter about e-commerce operations and needs a concrete figure for how much automated customer support one helpdesk vendor actually handles over a recent period, with a date she can cite.

Richpanel gives one in its Claude marketplace listing, Richpanel AI. Richpanel reported that in the 90 days through October 5, 2026, it processed more than 700 billion tokens, with the precise figure being 735 billion, across 12.6 million AI conversations. Tokens are the units of text that language models read and write, so the figure measures the volume of text passing through the AI. When Leila quotes it, she keeps the window attached, the 90 days ending October 5, 2026, and names Richpanel as the party reporting it, since the numbers describe that period and come from the company itself.